**I've set up several Claude plugins, and I like to know what each one exposes before adding it. What can Claude actually call through the Epiq AI one?**

The Epiq AI plugin, which its Claude marketplace listing describes as a way to accelerate fact research in legal and compliance matters, provides five tools:

- `list_collections`
- `list_my_accounts`
- `list_projects`
- `search_documents`
- `search_entities`

Three of the names begin with `list_` and cover collections, accounts and projects, while the other two begin with `search_` and cover documents and entities. The listing says the plugin surfaces Epiq AI™ project and matter information directly in Claude and supports natural language queries.